**When a Zoom Team Chat bot should store state**

A bot that runs multi-step workflows, handles approvals, or links Zoom users to users of an internal system should store state. That recommendation comes from the Zoom plugin, a partner-built Claude plugin for planning, building and debugging Zoom integrations, published in anthropics/knowledge-work-plugins on GitHub. The three cases appear in the plugin's team-chat skill, in the example titled "Database Integration (Stateful Bots)".